An operations analyst has been pasting supplier invoices into the Claude chat window one at a time. He knows some programming and would like to try calling Claude from his own script, but he isn't sure whether his company's subscription gives him anything toward programmatic use.

It does if the company is on the Claude Team plan. The Claude API is the interface through which code, such as his script, calls Claude, and three plans include monthly credits for it: Max, Ultra and Team. On the Team plan, monthly API credits are listed among the features of Standard seats, and Premium seats include all Standard features too.

These are credits for the Claude API. Usage credits are a different Team feature: prepaid credits that let members keep working in Claude, Cowork and Claude Code after reaching their included limits.